Webinar Events is a category in the webhooks reference of the Zoom plugin, a partner-built plugin in Anthropic's knowledge-work-plugins repository. It holds four Zoom webhook event types. `webinar.created` fires when a webinar is scheduled, `webinar.started` when it begins, `webinar.ended` when it ends, and `webinar.registration_created` when a new registration comes in.